**Two edits to switch file formats**

Moving from slides to a Word report takes two edits in a Python request that uses Agent Skills on the Claude API: a new Skill identifier (`pptx`, `xlsx`, `docx` or `pdf`) and a new prompt. Everything else can stay put, so both values can become arguments of a helper, with `client` as the SDK client:

```python
def make_file(skill_id, prompt):
    return client.messages.create(
        model="claude-opus-5-6",
        max_tokens=16000,
        container={
            "skills": [{"type": "anthropic", "skill_id": skill_id, "version": "latest"}]
        },
        messages=[{"role": "user", "content": prompt}],
        tools=[{"type": "code_execution_20260521", "name": "code_execution"}],
    )

response = make_file("docx", "Write a 2-page report on the benefits of renewable energy")
```

The shared call underneath is `client.messages.create`.